At a manufacturing firm, every internal service ships telemetry over gRPC, so a site reliability engineer assumes he can reuse that receiver for audit data from the Claude add-ins in Word and Outlook.

That will not work. The Claude for M365 add-in cannot use gRPC because of constraints in the Office WebView, the embedded browser that hosts the task pane. It exports over OTLP/HTTP, the HTTP form of the OpenTelemetry protocol, so his collector needs an OTLP HTTP receiver. The add-in uses two paths under the collector's base URL:

```
{your_url}/v1/traces
{your_url}/v1/logs
```

Traces go to the first path and log records to the second. He sets `otlp_endpoint` to the base URL only, starting with `https://` and not ending in `/v1/traces`, because the add-in appends the paths. This applies to Claude Enterprise organizations and to direct-provider deployments on Amazon Bedrock, Google Cloud Vertex AI, Microsoft Foundry, or an LLM gateway.